# Troubleshooting: missing types and fields after upgrading the Anthropic TypeScript SDK

These entries cover beta names that the Anthropic TypeScript SDK renamed or removed in 0.122.0 (2026-08-27) and 0.123.0 (2026-09-01).

**Symptom: container code typed as `BetaSkill` no longer fits.**
Release 0.122.0 reassigned the name. The beta Messages entry `{type, skill_id, version}` inside `BetaContainer.skills` was renamed `BetaContainerSkill`. `BetaSkill` was given to the Skill object from `client.beta.skills.create()`, `retrieve()` and `list()`, which had been typed `SkillCreateResponse`, `SkillRetrieveResponse` and `SkillListResponse`. `BetaSkillParams`, used on requests, was untouched.

**Symptom: `display_title`, `latest_version` or `version` is not found.**
As of 0.122.0, the fields on `BetaSkill` are `display_name` and `latest_version_id`, and `SkillCreateParams` also takes `display_name`. The Unix-timestamp `version` field was dropped, and a `BetaSkillVersion` is identified by its `skver_…` `id`. `BetaSkillVersion` and `BetaDeletedSkillVersion` replaced the `Version*Response` types.

**Symptom: `has_more`, `first_id` or `last_id` is missing from a file list.**
Those belonged to `BetaFileMetadataPage`. Since 0.122.0, `client.beta.files.list()` returns `BetaFileMetadataPageCursor`, a `PageCursor<BetaFileMetadata>` holding `data` and `next_page`. `FileListParams` uses `page` and `ids` in place of `before_id` and `after_id`. Loops that use `for await` auto-pagination were not affected.

**Symptom: a beta user profile has no `relationship`.**
Release 0.123.0 removed it in favor of `access_type` and added `external_user_onboarded_at`. Two later releases extended user profiles further: 0.125.0 (2026-09-10) brought `external_user_details` and the `user-profiles-2026-09-04` beta value, and 0.126.0 (2026-09-15) gave the user profiles methods a `workspace_id` parameter.